A chat message is the wrong place for an API key when Claude is helping you configure a Claude Code cloud environment. Suppose Claude proposes settings and then requests a key it needs. Instead of typing the key into the conversation, go to claude.ai/code and put it in the form Claude displays. A key entered that way is kept on the environment, outside the VM the session runs in, as a network secret.